**`docker compose logs -f cma-server`**

`docker compose logs -f cma-server` follows the server's log in a self-hosted Claude Managed Agents Compose stack. It is the second of two startup commands, the first of which builds and starts the containers:

```bash
docker compose up --build -d
docker compose logs -f cma-server
```

Watch the output for a line containing `msg="cma-server listening"`. Once it appears, press Ctrl+C to stop following the log.